A video-editing assistant has a rendering function that takes a long time to finish. The developer's code waits for each render before replying to Claude, so the whole conversation stalls in the meantime.

Async tools on the Claude API are an optional way to handle a slow user-defined tool, meaning one whose schema and code the developer writes and runs. In the standard agentic loop, the application runs the tool that Claude requested in a `tool_use` block, formats the output as a `tool_result` block, and repeats while `stop_reason` is `"tool_use"`. With an async tool, the application answers the call with a `tool_result` block before the tool finishes, then sends the output later.

For the renderer, he would answer the call early and deliver the render's output afterward. Using async tools requires changing the standard loop.